A long string of gibberish sits in every stored conversation of a home renovation planning assistant. It comes from the stronger model that guides the fast one, and the developer considers replacing it with a short placeholder before sending the history back.

That string is the advice. The assistant uses the advisor tool (Messages API, beta header `advisor-tool-2026-03-01`), in which an executor model consults an advisor model. With `claude-opus-5-6` as the advisor, the `advisor_tool_result` block holds an `advisor_redacted_result`, and the server decrypts its `encrypted_content` for the executor on the next request. The block must go back exactly as received. The rule is identical for the plaintext `advisor_result` variant that `claude-opus-4-8` returns, so its `text` shouldn't be trimmed or reworded either.

In the Python SDK, appending the full assistant content keeps the blocks intact:

```python
messages.append({"role": "assistant", "content": response.content})
messages.append({"role": "user", "content": "Now schedule the kitchen work."})
```